Policy evaluation by an enterprise identity provider (IdP) happens when the MCP client asks to swap its stored ID Token, received at user login, for an ID-JAG. The ID-JAG is what the client needs in order to request an MCP access token, and the IdP returns it only after evaluating its policy. This ordering comes from the flow in SEP-990, the Model Context Protocol proposal created on 2025-06-04, which records the accepted design and leaves out later protocol changes.